**Q: When I list chats through Anthropic's Compliance API, the newest ones come first, right?**

A: No, the order runs the other way. The List chats endpoint sorts its results chronologically, in ascending time, by the `order_by` key, so earlier entries appear before later ones. When two chats tie on that key, the tie is broken by id.

```
GET /v1/compliance/apps/chats
```

What comes back is chat metadata, and the endpoint has filtering capabilities meant for targeted compliance review. To read the message history of one particular chat, the Compliance API has a separate endpoint, `GET /v1/compliance/apps/chats/{claude_chat_id}/messages`.